**Claude GitHub App repository access**

The Claude GitHub App gives Code Review for Claude Code (Team and Enterprise plans) access to repositories on GitHub, and which repositories it can reach is managed on GitHub's side. If repositories don't appear in the admin panel after installation, check this access first. Open the GitHub organization's settings, find the app under **Installed GitHub Apps**, and see whether it has access to all repositories or only selected ones.